A product manager at a small telehealth startup wants her two developers to add video calls to a Windows desktop app, and none of them knows where to begin with Zoom's documentation. One starting point is the Zoom plugin, a Claude plugin kept in Anthropic's knowledge-work-plugins GitHub repository under `partner-built/zoom-plugin`. Its README describes it as a plugin for planning, building and debugging Zoom integrations, meant to help choose the right Zoom surface without making the user read the whole doc tree first. For her team's case, the plugin's `meeting-sdk` skill contains a guide titled "Authentication Flow Pattern", at `skills/meeting-sdk/windows/examples/authentication-pattern.md`. That guide covers authenticating with the Zoom Windows SDK using JWT tokens, with a numbered flow sequence and a complete working example in C++.